Someone preparing a new newsletter issue on beehiiv, or a first post, may be starting with only notes, a transcript, an outline, a link or a topic. Any one of these can be turned into a new post draft written in the voice of the publication itself. The Beehiiv plugin on the Claude marketplace includes an item for this purpose, called draft-post.